# The External Storage record and the draining state

Enterprise Frontier Safeguards (EFS), a beta offering on Claude Platform, separates a customer-owned bucket from Anthropic's record of it. The record is called an External Storage and has an ID that begins with `estrg_`. Deleting it through the Admin API removes the record only. In the Python SDK, the call is `client.beta.organization.external_storage.delete("estrg_01SDCCSbTxrXDpWc1phhtcfK")`, and the returned object carries the `id` that was deleted.

For an Amazon S3 bucket, the status determines how a delete is handled. A bucket in `pending_configuration` or `available` loses its record at once. A bucket in `active`, which a workspace is set to use, can't be deleted, because Anthropic refuses the call. The organization's policy is a separate gate: as long as it lists the bucket, the delete is refused.

The `draining` status begins when the bucket is detached from its last workspace. No timer ends it. The bucket remains `draining` until someone attaches it again or deletes its External Storage. Throughout that period, and up to the moment the delete finishes, both the bucket and Anthropic's access to it need to stay in place. Some organizations can't delete the record, such as those on Claude Platform on AWS after a workspace has used the bucket. They should consult their Anthropic account team before taking Anthropic's access away.

Use leaves a lasting link. After any workspace has used an S3 bucket, regard its bucket name, KMS key and IAM roles as tied to your organization.

Google Cloud Storage has its own constraint. Anthropic caps the number of buckets, so a move to a new bucket starts with a conversation with your Anthropic account team.